**Q: Our gateway checks the signature and that the issuer is Anthropic. That proves the Claude Tag token came from our org, right?**

No. One issuer serves every Claude Tag organization, so a valid signature and issuer prove only that Anthropic issued the identity token. In Federated agent access, what ties a token to your organization is the subject (`sub`) or the `tenant` claim, and your verifier must always check one of them.

Review your issuer comparison too. The `iss` claim must match this value exactly, including the `/agents` path:

```text
https://identity.anthropic.com/agents
```

A gateway that stops at signature and issuer would accept tokens issued to another organization's Claude Tag agents.